A Primary Owner on a Claude Team or Enterprise plan who is looking for security center attestation data will not find it in the file produced from Organization settings > Data and privacy. That data is excluded from the Claude organization data export, which covers conversation data and the organization's user data.